Overnight, a retailer's stock-watching agent started receiving `400 Bad Request` on polls that had worked for weeks. Its operator, Hassan, has it retrying the identical request in a loop. The agent uses the MCP Events extension (SEP-3415, created 2026-10-05, status Final) over Streamable HTTP, and the error it receives is `HeaderMismatch` (`-32020`).

Subscription arguments that a server annotates with `x-mcp-header` in the event type's `inputSchema` travel as `Mcp-Param-*` headers. Servers validate those headers against the request body and reject a mismatch with HTTP `400 Bad Request` and `HeaderMismatch`. Resending the same headers repeats the same mismatch.

A client that receives this error SHOULD call `events/list` again and retry with the headers that the current `inputSchema` calls for. Hassan replaces his loop with those two steps: reload the event types, then rebuild the headers from the schema and send again.